The owner of a bike repair shop reads his monthly promotion plan and disagrees with one pick. He wonders whether he can change it, and what form the finished plan takes once he is satisfied.

He can change it. The content-strategy skill in Anthropic's Small Business plugin, which builds a 30-day brief of what to push, hold and offer, tells Claude to iterate on the brief if needed. The shop owner says what to adjust, and the brief is revised.

Once he approves, the skill tells Claude to return the final brief as structured JSON, a machine-readable data format, ready for downstream tools. One of those is `social-content-engine`, the skill that handles asset generation from the brief. The order is fixed: revisions first, then the owner's approval, then the JSON.